Omar is building an infrastructure change in a draft pull request. He asked Claude to review it on every push, then pushed twice more and saw no new review.

He had commented `@claude review always`, a command in Code Review, Claude's managed review service for GitHub pull requests. The command starts a review and subscribes the pull request to push-triggered reviews. On a draft, however, the subscription takes effect only once the pull request is marked ready for review, so his pushes to the draft started nothing.

Omar has two options. He can mark the pull request ready, after which his pushes start reviews. Or he can keep it as a draft and post `@claude review` as a new top-level comment each time he wants one, because comment commands run on drafts.